A backend developer is writing the accounting code for his company's model proxy. He needs to know exactly where in an incoming request to find the name of the person who used Claude Code, given that requests arrive by way of a Claude apps gateway.

When the proxy's entry under `upstreams` in `gateway.yaml` has `forward_user_identity: true`, the gateway adds three headers to every request it forwards there. `x-claude-gateway-user-id` holds the developer's subject at the identity provider (IdP), taken from the token's `sub` claim. `x-litellm-end-user-id` and `x-claude-gateway-user-email` both hold the developer's email, when the IdP supplied one. His code should allow for both email headers being absent when the token has no email.

The setting needs Claude Code v2.1.233 or later on the gateway and a `provider: anthropic` upstream whose `base_url` is a proxy his company operates.